**Q: Beta skill version objects in the Java SDK: where did the timestamp `version()` go?**

Anthropic Java SDK 2.59.0 (2026-08-27) removed it. In that release the beta Skills service, `client.beta().skills()`, adopted the generally available shapes, and the Unix-timestamp `version()` field on skill versions was dropped. A skill version became addressed by its `id()`, a value that starts with `skver_`.

The classes changed names at the same time. The `Version*Response` classes were replaced by `BetaSkillVersion` for a skill version and `BetaDeletedSkillVersion` for a deleted one. If your code identified a version by the timestamp, switch it to read `id()` from the `BetaSkillVersion` and use that `skver_…` value.